A toy maker has discontinued a product line and no longer wants its launch-copy plugin anywhere. The developer needs to know what the removal call returns and what remains afterward.

The Claude Enterprise Plugins API handles this with `DELETE /v1/organizations/plugins/{plugin_id}` and the `write:plugins` scope. In Python:

```python
client = anthropic.Anthropic()

deleted_plugin = client.organization.plugins.delete("plugin_01Hq3vX8kZcN2mB7pR4tY9wL")
```

```json
{
  "type": "plugin_deleted",
  "plugin_id": "plugin_01Hq3vX8kZcN2mB7pR4tY9wL",
  "id": "plugin_01Hq3vX8kZcN2mB7pR4tY9wL"
}
```

Once this response arrives, the plugin, all of its versions and their files have disappeared from every read, and members are no longer served it. There is no undo, and the call cannot be aimed at one version.

It applies to plugins in a `manual` marketplace. A plugin whose marketplace is synchronized from Git returns `400`. Remove that one from the repository, or remove the marketplace in claude.ai.